**Redacted thinking block: bug or expected? Claude API.**

Expected. When thinking is in use, meaning that Claude reasons before it answers, a Claude API response can carry two block types for that reasoning: thinking blocks and redacted thinking blocks. Code that reads responses should be ready for both.

These blocks come with summaries and signatures. They can reach your application through streaming, and your application can send them back to the API in a later request.

Don't estimate cost from a summary's length. The full thinking is billed as output tokens whether or not the response shows it, while writing the summary has no charge. The field `usage.output_tokens_details.thinking_tokens` reports how much of `usage.output_tokens` went to thinking.